**Q: Doesn't `best` give me Fable in Claude Code? That's why I've been using it.**

It used to, but that ended in Claude Code v2.1.321. In that release, the `best` alias changed to resolve to the same model as `opus`. Earlier versions used the model that `fable` resolves to, and only where Fable was available. On v2.1.321 or later, choosing `best` therefore gives you whichever Opus version the `opus` alias selects on your provider. If you want a Fable model for your hardest and longest-running tasks, select the `fable` alias directly, and run `/status` to check which model the session is using.